**Bug ticket: every customer is quoted $100.00 per month**

*Report.* A tester using the prototype car insurance chatbot, built with the Claude API and the Anthropic Python SDK, asked for quotes on three different vehicles. Each premium came back as $100.00 per month, and the tester asked whether the model was calculating badly.

*Finding.* The model is not the cause. `config.py` holds the model setting, `MODEL = "claude-opus-5-6"`, and that model is given a client-side tool named `get_quote`. A client-side tool definition performs no calculation. It lets Claude signal that the application should run the tool with the arguments Claude specifies, and the number comes from application code. In Anthropic's customer support example, that code is a placeholder:

```python
def get_quote(make, model, year, mileage, driver_age):
    """Returns the premium per month in USD"""
    time.sleep(1)
    return 100
```

The function ignores all five arguments, pauses for one second, and hands back 100. The two decimals come from the dispatcher method in `chatbot.py`:

```python
def handle_tool_use(self, func_name, func_params):
    if func_name == "get_quote":
        premium = get_quote(**func_params)
        return f"Quote generated: ${premium:.2f} per month"

    raise Exception("An unexpected tool was used")
```

Here `func_params` is the `input` of Claude's `tool_use` block, expanded into keyword arguments. Any tool name other than `get_quote` raises the exception on the last line.

*Resolution.* Replace the body of `get_quote` in `config.py` with a call to an HTTP endpoint or a database that returns the monthly premium in USD. `chatbot.py` picks the function up through its existing import, which also brings in the system prompt string, the tool list and the model name:

```python
from config import IDENTITY, TOOLS, MODEL, get_quote
```